While debugging a long session, a platform engineer named Wei finds that the request bodies in his telemetry collector end before the latest turns. He is tempted to raise the length limit to its ceiling.

In Claude Desktop on 3P (third-party deployments), request and response bodies are captured when `otlpContentCapture` includes the `rawApiBodies` category. The key `otlpAttrMaxChars` (integer, 256 to 15,000,000, since version 2.31226.0) caps the length of captured content in characters, and a request body cut by that cap loses its newest messages.

To capture whole bodies, Wei should set `otlpAttrMaxChars` just above his longest body, not at the maximum. He should also keep the collector's request size limit at a few times that longest body. A collector refuses an export over its limit, and every event in that export is lost.